**Q: I've written sell-side notes for years, and my understanding is that Anthropic's initiating-coverage template wants dense pages and won't let a chart sit alone on a page. Is that accurate?**

That's accurate. The report template of the initiating-coverage skill, found in the equity-research plugin of the anthropics/financial-services repository, lists both rules under its critical formatting guidance for the equity research initiation report.

The first is "MAXIMUM DENSITY": every page should be packed with information, with text, charts and tables interspersed throughout. The second is "NO ORPHANED SECTIONS", which the template spells out as "Never have a section header alone or a single chart on its own page." A third rule in the same list says the report's 20-30+ chart images are to be embedded within text sections.